GCS with a customer-managed key is one suitable remote backend for state produced by the Anthropic Terraform provider (`anthropics/anthropic`). Two other examples are HCP Terraform and S3 configured with a KMS key and least-privilege IAM. Whichever you pick, it should be encrypted, versioned, access-logged, access-controlled and locking. The `.tfstate` files themselves must never be committed.